**Q: We fixed our Entra email mapping and resynced, and now people get an out-of-seats error in Claude. How can we be out of seats?**

Ghost accounts may be holding them. These are the accounts that SCIM provisioning originally created with the wrong email from Microsoft Entra ID. They can remain in your Claude organization, occupying seats that can never be used. If they fill all contracted seats, new logins fail with an out-of-seats error even though the mapping is now correct. Contact Claude's Support team to deprovision them. Once they're removed, people with the corrected email may need to be re-invited or re-provisioned. This applies to Enterprise plans and Console organizations using SCIM.